**Describing an inherited setup in a handover note**

A new hire at a brewery-management software company inherits a recipe-scaling agent. Her predecessor followed the getting-started steps and left one command running. She needs to write down what kind of deployment this is and what could change.

The self-hosted sandboxes quickstart for Claude Managed Agents (beta) runs a single `ant` CLI worker that polls continuously and runs every session in one process. That amounts to answers to the two decisions every worker deployment involves.

The first is how the worker claims work. The quickstart is always-on; the alternative is webhook-triggered, waking on `session.status_run_started`, which the SDK workers support and the CLI doesn't. The second is where each session runs. The quickstart is in process, with tool calls sharing one working directory; the alternative launches a fresh sandbox per claimed session.

Her note can read "always-on, in process" and list each alternative beside it.